The `/fact-check` command of the research agent in Anthropic's claude-agent-sdk-demos repository sets out a verification process in five numbered steps. Claim decomposition comes first, then source search, verification assessment, context analysis and, last, source quality evaluation. In that order, the prompt has Claude split the claim into parts, gather evidence, assign each part a verdict, look for missing context, and rate the sources.